I assume the Tres Finance skill shows me the proposed rules in a table and lets me revise them before anything is final. Correct?

Yes. In Step 5 of the tres-erp-rule-suggestions skill, in the TRES Finance plugin for Claude Code, Claude proposes the ERP rule set as a table, and it does so only after you have agreed on the architecture. The columns are number, rule name, conditions and accounts. A sample row looks like this:

| # | Rule Name | Conditions | Accounts |
|---|---|---|---|
| 1 | ETH Inventory | asset_class=Ether | inventory_account=... |

Step 6 is approval: Claude presents the final rule table and iterates with you until you approve it.